Citations drawn from web search or recalled from a model's training data carry a higher risk of fabrication, so a reviewer should check them first. To make them visible, Claude labels them `[web search — verify]` and `[model knowledge — verify]`. Pasted items get `[user provided]`, while `[<regulator or research tool>]` identifies material retrieved from a primary source, a policy library or an MCP tool. Cross-references and policy excerpts are labeled as well, and no label may be removed or collapsed. This attribution rule is part of policy-diff, a regulatory-legal plugin skill in Anthropic's claude-for-legal repository.